A privacy counsel is responsible for deciding whether her company comments on proposed rules, yet she got no message when a new one appeared in the tracker. In the regulatory-legal plugin from Anthropic's claude-for-legal repository, the `comments` skill calls for a Slack direct message to the comment decision owner on first detection of an NPRM (notice of proposed rulemaking). The entry itself is populated by the plugin's reg-feed-watcher skill. The message depends on two conditions: the Slack MCP must be configured, and `owner_slack` must be set. Both have to hold, so these are the two things she should check. She can still see every open comment period, with its deadline and owner, by running `/regulatory-legal:comments`.